**Plugins leave beta: version 2.20.0 of Anthropic's `ant` CLI**

On 2026-12-14, version 2.20.0 of the `ant` CLI added support for plugins and plugin marketplaces outside beta. The beta methods and commands remained, but they stopped sending the `ce-plugins-2026-09-01` beta header because the API no longer required it.

Several names and shapes changed for existing beta callers. The operation that writes a plugin's installation setting had been called `set` in beta. In both the SDK libraries and the CLI it became `update`, matching its name outside beta. The target of an installation setting lost its `organization_member` variant.

In the SDK libraries, the error and details types for six errors dropped their Beta prefix and left the beta namespace: `plugin_name_taken`, `registration_pending`, `scan_failed`, `scan_pending`, `skill_name_taken` and `unsupported_charset`. Plugin types that had been nested under each place they were used became shared named types.

One change deserves particular care because it produces no error. The field `content_scan.reason` became an enum, and its values moved from kebab-case (words joined by hyphens) to snake_case (words joined by underscores). The value `credential-exposure` turned into `credential_exposure`, so code comparing against the old strings simply stops matching.

Plugins also figure in Claude Tag Bundles, whose support arrived in stages around this release. Version 2.18.0 (2026-12-09) added the Bundle repositories and plugins endpoints, 2.20.0 added read-only repositories, and 2.24.0 (2026-12-22) added credentials, domains, and the ability to create and rename Bundles.